After adding model routing to a crossword-construction helper, a developer wants to know where the handoffs show up in the preserved-thinking migration tooling, and whether they inflate the count of broken conversations.

They are reported separately. `prefix_diff.py`, which compares pairs of Claude API requests, prints `model_switch=A->B` on the pair where the `model` field changed. It never prints the model change as a MISMATCH; `model` is not part of the conversation record that a thinking block's `signature` holds.

The preserved-thinking probe tracks the other effect of a switch: thinking blocks dropped because the current model cannot read them. It prints `model_drops=N` per turn and `model_drop_turns` per conversation. Both stay outside the prefix-break count, which covers edits to earlier content. Report the drop figures as reasoning lost by routing, next to the prefix breaks.